**Which parts of an Agent Skill does Claude have before it opens anything, and which parts does it fetch later?**

At startup, only the metadata is there. The `name` and `description` fields from the YAML frontmatter (the header block in `SKILL.md`) of all Skills are loaded into Claude's system prompt. The rest stays on the filesystem. Claude reads `SKILL.md` itself, and any other file in the Skill, on demand with bash Read tools when it needs them. Since Claude uses `name` and `description` to decide whether to trigger a Skill for the current task, they should state clearly what the Skill does and when to use it.